**Lifetime limit of a workflow run**

The lifetime limit bounds how long a workflow run can last in Claude Managed Agents (beta). A workflow run is the execution of a program that an agent wrote to run other agents, and the agent can set the limit when it starts the run. Time that the run spends waiting on your client counts toward the lifetime. Pausing does not stop the lifetime from passing either, so a run that stays paused can end with `timeout_error`.